**Q: The Code tab in Claude Desktop stopped being available to our whole team right after HIPAA was applied to our org. Did something break?**

This can be an effect of the change itself. Applying the HIPAA configuration, an organization setting on Claude Enterprise plans, can turn off the Code tab of Claude Desktop for your organization.

If your developers use the Code tab, ask an Owner to open **Organization settings > Claude Code** (https://claude.ai/admin-settings/claude-code) and make sure that the **Desktop** toggle is on. Then reload Claude Desktop or sign in again.

An outdated app shows a different symptom. The HIPAA configuration requires Claude Desktop v2.19675.0 or later, and older versions display an **Update required** dialog that tells the developer to update in order to keep using the Code tab.